The setup component of MCP tunnels on Claude Platform (research preview) is the `setup` binary, which ships inside the `mcp-proxy` image. With programmatic access, the mode in which credentials are provisioned automatically over Workload Identity Federation, it runs alongside the proxy and cloudflared containers to provision their credentials. The same binary provides `renew-cert`. In Helm it appears as the setup Job, a pre-install hook, and in Compose it appears as the `setup` service, a Compose profile.